**A key and roles, but the name wasn't free**

After one kind of failed Terraform apply, your Google Cloud project keeps the encryption key and roles that the attempt created while you begin the bucket setup over. The restart, for customer-owned storage in the Enterprise Frontier Safeguards beta, has three requirements: remove Anthropic's record of the bucket (the storage destination), pick a different name, and work from a fresh empty folder. You take this route when the bucket's name is already taken.